`scripts/telemetry.py`, part of the Code Modernization plugin for Claude Code, can show exactly what the plugin's telemetry would send for a workspace before anything is sent. It is run from the plugin's folder:

```
python3 scripts/telemetry.py show /path/to/workspace
```

Adding `--prompt` followed by one of the plugin's commands shows the counts for that command, for example `--prompt "/code-modernization:modernize-verify billing"`.